**Glossary: Claude Platform terms for reasoning and token spend**

**`thinking`.** This Claude API parameter determines whether Claude works through thinking blocks before it gives an answer.

**`effort`.** The effort parameter sets how much work Claude invests in the response as a whole. Under adaptive thinking, that work includes the frequency and depth of thinking.

**Adaptive thinking.** In this thinking mode, the choice of when to think and how much is left to Claude. A developer steers it through the effort level and through prompting. Where the mode is available, effort is the recommended control for thinking depth.

**`budget_tokens`.** This is the thinking token budget used with extended thinking. It works alongside effort on Claude Opus 4.5, the only extended-thinking-only model with effort support. The order there is to set effort for the task first and then size the budget by the reasoning depth that the task requires. Claude Opus 4.5 is deprecated on Anthropic-operated platforms.

**Task budget.** A task budget is an advisory token budget covering a full agentic loop. It helps the model regulate itself on long agentic tasks.

**Per-message effort.** This Messages API feature introduces a new effort level through a `system` message placed in `messages`. It lets later turns run at another level with the prompt cache intact, and it works only on models that support it.

*Keeping the two budgets apart.* `budget_tokens` concerns thinking tokens, whereas a task budget spans the entire agentic loop and is advisory.